"Do we need backoff logic around this?" asks a reviewer at a stock-photo agency, looking at the agent job that captions new uploads at the top of each hour. The answer depends on where the rate limit strikes.

The job is a scheduled deployment in Claude Managed Agents (beta header `managed-agents-2026-04-01`), which creates a session at every cron firing. If the trigger itself is rate-limited, a failed run with `session_rate_limited_error` is recorded immediately. No retry follows, and the schedule tries again at its next occurrence, an hour later here. Rate limits on API calls inside a running session are a separate matter, handled by the session itself.

This Python loop finds the skipped hours:

```python
for run in client.beta.deployment_runs.list(deployment_id=deployment.id, has_error=True):
    if run.error.type == "session_rate_limited_error":
        print(run.created_at, run.error.message)
```

When an hour can't wait, `client.beta.deployments.run(id)` triggers a manual run.